Why did last week's migration script rename the wrong tables? The platform lead at an airline's loyalty program, a Claude Enterprise customer, knows an engineer wrote it with Claude Code and wants a postmortem tool that finds such sessions and shows the full exchange.

The Compliance API can list the sessions that users run in Claude apps and agents, including Cowork and Claude Code, and retrieve their transcripts. Access requires a Compliance Access Key with the relevant scope.

Two groups of endpoints are involved. Local session endpoints cover sessions on users' machines, captured while users are signed in with their Claude Enterprise account, which is where this Claude Code session would appear. Remote session endpoints cover sessions such as Cowork started on claude.ai web or mobile. Both count against the shared 600 requests per minute per parent organization, and remote endpoints carry a second request budget.